**How can I tell when an MCP group's charter was changed and what was different?**

Look at the end of the charter. The template in SEP-2149 (MCP Group Governance and Charter Template, created 2025-01-15, status Final) closes with a Changelog section, the ninth and last, which tracks charter versions with the date and the changes made. It is not marked WG only, so both Working Groups and Interest Groups keep one.

The amendments recorded there follow a set process: a Lead, Facilitator or Core Maintainer proposes the change, and Core Maintainers approve it.